**When `/workspace` can't be created on a Mac**

Trying to make `/workspace` on macOS fails because the root volume is read-only. A worker for a Claude Managed Agents self-hosted sandbox (beta) therefore uses a folder under your home directory, such as `~/workspace`. If skills are part of the agent, its system prompt needs the folder's full path, as shown by `echo ~/workspace`. Create the folder, then hand it to the `ant` worker through `--workdir`:

```bash
mkdir -p ~/workspace
ant beta:worker poll --workdir ~/workspace
```